Five AWS accounts, each used in two regions, need five access requests for Amazon Bedrock zero data retention (ZDR) for end customers, not ten, since the request is per account. Checking models and setting the retention mode follows regions instead: it's repeated in both regions of every account that has ZDR, and skipped in any account without it. For a company working through many accounts like this, the recommended way to request access is the AWS CLI.